**New here: why doesn't the Apple example pull out management's explanation of sales changes?**

I'm working through the Claude Cookbook's "Using Haiku as a sub-agent" notebook in Python. The question asks for key contributors, but that part of the extraction comes back empty. Did I break something?

**Answer:** The published sample output has the same gap, and the input documents cause it. Apple's consolidated financial statement PDFs don't contain Management's Discussion and Analysis (MD&A), segment commentary, or management's narrative about what drove net sales. The Claude Haiku 5.5 sub-agent (the model call that reads one PDF) said so in its Q4 FY23 report. It noted that finding those drivers would require reviewing the MD&A section of the Form 10-K or the earnings press release.